**Q: Are there any attempts in a server-side fallback chain that Anthropic doesn't charge for?**

Yes. With server-side fallback, the Claude API beta feature (header `server-side-fallback-2026-07-01`) that retries a refused request on another model, two kinds of attempt are never billed: one that sticky routing skipped, and one that couldn't start. Sticky routing is what skips the first model on later turns when you keep `fallbacks` in the request.

A third kind is conditional. An attempt that declined before producing any output is billed only if the refusal belongs to one of the billed categories; outside those categories it costs nothing. An early refusal is therefore sometimes free and sometimes not. Attempts that declined partway through their output are billed.